Your tool loop may receive a request to wait at a point when it has no job in progress. That's possible on the Claude Messages API, because nothing ties Claude's waiting to the presence of a running async call (one answered with `status: "running"`). A loop therefore needs a handler that replies in this case as well as the usual one. The condition that opens the door is simply having the wait tool, `wait_20261101`, declared in `tools`.